A network glitch, a user taking a break or a system restart can each interrupt an exchange with an AI, and the exchange needs to carry on afterward the way a conversation between people picks up again. Stateless systems of the traditional kind do not provide this, because they are tuned for scalability and drop their context on disruption. Accenture called this requirement resilience and, in Anthropic's 2026 State of AI Agents report, described it as the technical challenge facing conversational AI.